**Telling which area a Bitmovin tool belongs to**

The opening part of a tool's name shows which of five areas it falls under. A name starting with `player_` belongs with the Player tools, `streamlab_` with Stream Lab, `observability_` with Observability, `encoding_` with encoding and `general_docs_` with documentation. For instance, `player_list_licenses` sits in the Player group. This naming covers every tool in the marketplace listing for the Bitmovin connector for Claude.